Priya maintains a scheduling tool for a chain of physiotherapy clinics and is adding a "Connect Zoom" button. A colleague warns her that someone could forge the request that finishes the sign-in, and she wants to know what stops that.

The defence is the OAuth `state` parameter, which prevents Cross-Site Request Forgery (CSRF) attacks in OAuth flows. It is taught on a concept page in the Zoom plugin, a partner-built Claude plugin for planning, building and debugging Zoom integrations. The plugin lives in the GitHub repository anthropics/knowledge-work-plugins under `partner-built/zoom-plugin`, and the page is `skills/oauth/concepts/state-parameter.md`.

The method is for her app to create a random value, keep it in the user's session, and send it with the authorization request. Zoom returns it in the callback, and the app rejects any callback whose value differs from the stored one.